**Q: I'm new to docx-js. How does the S&P Global tear-sheet skill lay out details like ticker and market cap under the company name, and what do I pass in?**

The skill's `createHeaderBanner(companyName, leftFields, rightFields)` function builds a key-value table for them. That table has a single row, spans 100% of the width, and contains two cells of 50% width each, with `BorderStyle.NONE` borders and a white fill. You pass `leftFields` and `rightFields` as arrays of `{ label, value }` objects, one array per cell. Every object becomes one paragraph with a bold run for the label and a regular run for the value, both at size 18:

```javascript
new TextRun({ text: f.label + "  ", bold: true, size: 18, font: FONT }),
new TextRun({ text: f.value, size: 18, font: FONT }),
```